**Q: Am I supposed to write `summary.narrative` by hand for a hillclimb run, and what format does it take?**

It's model-authored rather than something you draft. In hillclimb's `state.json`, `summary.narrative` is a markdown string holding a running executive summary of the run.

The text doesn't stay fixed: it gets rewritten after every round, so what you read partway through is a version that the next round replaces. It is finalized as a 4-part summary. If you plan to quote it, use that finalized version. Both `narrative` and the `summary` object around it are optional in the v2 schema, and the renderer hides them when they are absent.